**Keep both IDs if you plan to change a vault credential later (Java)**

Adding a credential to a Claude Managed Agents vault (the beta feature that stores MCP server credentials) needs one ID, the vault's, passed as the first argument. Changing that credential afterward uses two IDs in the Anthropic Java SDK. The credential's own ID takes the first position, and the vault's ID is set inside the params. Copying the create call's argument order into an update therefore puts the wrong ID first. The setter for the vault is `.vaultId(...)` on `CredentialUpdateParams`.

```java
client.beta().vaults().credentials().update(credential.id(),
    CredentialUpdateParams.builder()
        .vaultId(vault.id())
        .auth(BetaManagedAgentsMcpOAuthUpdateParams.builder()
            .accessToken("xoxp-new-...")
            .expiresAt(OffsetDateTime.parse("2026-05-15T00:00:00Z"))
            .refresh(BetaManagedAgentsMcpOAuthRefreshUpdateParams.builder()
                .refreshToken("xoxe-1-new-...")
                .build())
            .build())
        .build());
```